# Runbook review: maintenance on an Inference hooks server

A reviewer comments on a draft runbook from a Claude Enterprise organization. The organization uses Inference hooks, which hold prompts and tool calls until its AI security server returns an allow or deny verdict.

**Draft: "Before maintenance, turn off Allow for your organization."**
That switch, in **Data and privacy** settings, does stop every check, but it also makes the Inference hooks settings unavailable until it is on again. For server work, turn **Enforce verdicts** off instead, which leaves the settings page open.

**Draft: "Stop the server immediately after flipping the switch."**
Allow some time. With **Enforce verdicts** off, checks and traffic to the server end within about a minute, and requests already in flight complete under the old setting.

**Draft: "Afterward, re-enter the endpoint URL and headers."**
Delete this step. Both levels of off keep the endpoint configuration, custom headers and signing secret.

**Draft: "Enforcement resumes automatically when the server is healthy."**
Automatic recovery belongs to the circuit breaker, which trips on sustained server failures, and it applies only to trips. After a manual pause, someone must turn **Enforce verdicts** back on. The same holds after a trip if any Inference hooks setting has since changed, secret rotation included.

**Draft: "If Allow for your organization was turned off, turning it on restores inspection."**
It doesn't. Re-enabling it clears a tripped breaker and forces **Enforce verdicts** off. Add a final step to turn enforcement on again when the server is ready.